Before rolling a set of banking tools out to her colleagues, an internal tools engineer wanted to see what actually happens when someone asks for an analysis of a takeover. She opened the Investment Banking plugin in Anthropic's GitHub repository anthropics/financial-services and read the file behind the `/merger-model` command.

She found a very short set of instructions. The first one reads:

```
Load the `merger-model` skill and build a merger consequences analysis.
```

Two things happen in that sentence. Claude is told to load a skill, a component that the plugin lists separately from its slash commands, and this one shares the command's name, `merger-model`. Claude is then told what to produce: a merger consequences analysis. The command file itself lays out no modeling steps, so the engineer's next stop for review was the `merger-model` skill that the command points to.